**Comparison: reaching the budget with and without async tools**

In Claude Managed Agents (beta), a session budget stops new work once list cost, the session's total at public list rates, reaches the cap. Whether the session uses async tools changes where the platform checks and what a client sees.

| | Without async tools | With async tools |
|---|---|---|
| When the cap is checked | Before each model request | Before each model request and before each tool call |
| Tool calls at the cap | Calls in the response that crossed the cap still run | New calls don't run once the cap is reached |
| What can still add cost | The in-flight request of each thread and its tool calls | In-flight requests and open work until it ends, including a call that you allow at the cap |

The route to the pause can be longer with async tools. The session may first go idle with `requires_action`. After you send a confirmation or a tool result, it can return to `running` without making any model request, and only then go idle with `budget_reached`. A client that stops reading at the first idle event would miss the budget pause.

The end state is the same in both columns. The session is idle with a `stop_reason` of `budget_reached`. It has not been terminated, and its history and sandbox are preserved like those of any idle session.

Workflow runs get their own notice. When a session reaches its budget with runs open, each run that isn't already idle receives a `workflow_run.status_idle` event.